**Q: I want a Claude assistant that investigates and advises but leaves files alone until I say so. Is that controllable?**

A prompt can steer it. On current Claude models, including Claude 4.6 and later models and Claude Haiku 4.5, a block like the following makes Claude more hesitant and less likely to start implementing right away:

```text
<do_not_act_before_instructions>
Do not jump into implementation or change files unless clearly instructed to make
changes. When the user's intent is ambiguous, default to providing information, doing
research, and providing recommendations rather than taking action. Only proceed with
edits, modifications, or implementations when the user explicitly requests them.
</do_not_act_before_instructions>
```

Under these instructions, an ambiguous request should yield information, research and recommendations. Edits are reserved for requests that explicitly ask for them.